**MCP calls that fail to authenticate in Claude Managed Agents**

An agent declares its MCP server, the session is created with a vault, and the calls still fail authentication. In Claude Managed Agents (beta), one cause to rule out is a credential that points at a different server from the one the agent declared. Compare the two addresses: the agent's `mcp_servers[].url` on one side, and the vault credential's `mcp_server_url` on the other.